The cold-start-interview skill of the `regulatory-legal` plugin, in Anthropic's `claude-for-legal` repository, tells Claude to assume that an answer probably exists in writing already. Its examples are a company description, playbook, escalation matrix, style guide, handbook, jurisdiction list or matter portfolio. For information like this, Claude is to prompt for a link or a paste before asking the user to type from memory. The default ask for anything longer than a sentence is "Paste a link or a doc, or give me the short version."